A research director wants to know how often her economists have Claude use extended thinking, including inside chats that turn into file-editing work. Her organization is on Claude Enterprise, and the team has Chat and Cowork unified (Cowork's features inside claude.ai chat) switched on.

The List User Activity endpoint, `GET /v1/organizations/analytics/users`, called with a key that has the `read:analytics` scope, answers part of the question. Its field `chat_cowork_unified_metrics.chat.thinking_message_count` gives the number of chat messages that used extended thinking while the unified mode was on. Any message counted in `chat_cowork_unified_metrics.sessions.message_count` is excluded from it, and the `sessions` object, which holds Cowork activity, carries no thinking count at all. Her report should therefore present the number as covering chat messages only.